**New to MCP here. When a tool pre-fills a form for someone, can that person see the values and change them, or are they locked in?**

They can see them and edit them. In the Model Context Protocol, these forms come from elicitation, a way for tools to ask for information when it's needed. SEP-1034, created on 2025-07-22, states that default values are visible to users, who can modify them before submission. Take an email reply tool that looks up the thread's participants and offers `"alice@company.com, bob@company.com"` as the default recipients. The user sees those addresses in the field and can change them before submitting. Pre-filling depends on the client, since one that doesn't support defaults may ignore them. Later protocol changes are covered by the current MCP specification rather than the SEP.